A newsroom tool has an editor agent that delegates to a fact-checking agent. The fact-checker is frozen, yet its calls still show up, and listing its sessions reveals nothing that explains them.

On a self-hosted Claude Managed Agents server, the editor is a coordinator and the fact-checker is its subagent. Pausing the subagent doesn't pause the coordinator's session. That session's sandbox can keep its access, and the subagent's calls can start or finish even at `paused`.

The listing looks clean because the list of an agent's sessions leaves out sessions of coordinators that use it as a subagent. To close the gap, find each coordinator whose sessions have the agent in `agent.multiagent` (`Agent.Multiagent` in C# and Go). Pause each of those coordinators with a `POST` to `$ANTHROPIC_BASE_URL/v1/agents/{agent_id}/pause`.